The Claude Batch API is the place for work that can wait. It halves the cost, a 50% discount, and carries no quality cost. What the developer gives up is immediacy, because results come back within 24 hours. Anthropic counts batch processing among the free wins on Claude Platform, meaning levers that cut spend without touching quality.